# Pairing session: Dana walks Ravi through the sandboxes install on GKE

Ravi has installed the server chart for self-hosted Claude Managed Agents on Google Kubernetes Engine (GKE). Next comes `cma-sandboxes`, the chart that runs the dispatcher and sandbox pods. His draft `cma-values.yaml`:

```yaml
platform: gke
image:
  registry: us-docker.pkg.dev/my-project/cma
egress:
  mode: publicInternet
  clusterCIDRs:
    - 203.0.113.10/32
```

**Dana:** Nothing here opens the path to your servers. Add this under `egress`:

```yaml
  cmaServer:
    pods:
      namespace: cma-server
      matchLabels:
        anthropic.com/role: server
    port: 8400
```

**Ravi:** Added. Is that everything?

**Dana:** Copy the `release` line from `cma-server-values.yaml` as well, or this chart refuses `helm upgrade` later. What does the cluster use for DNS?

**Ravi:** NodeLocal DNSCache.

**Dana:** Then add `gke: {dns: nodeLocalCache, kubeDnsUpstreamIP: <address>}`. Print the address with `kubectl -n kube-system get svc kube-dns-upstream -o jsonpath='{.spec.clusterIP}'`. With Cloud DNS for GKE, which Autopilot clusters use, the line would be `gke: {dns: cloudDns}`. Why `publicInternet`?

**Ravi:** Our commands need the whole internet, and the agents handle neither sensitive data nor untrusted content.

**Dana:** Those are the conditions for it, because sandbox code can send anything it can read to the public internet. If the commands needed no network, `closed` would fit, though `pip install` and `curl` to a website fail there. Go ahead:

```bash
helm install cma kubernetes/chart --namespace cma -f cma-values.yaml --wait
```

**Ravi:** How do I see a sandbox?

**Dana:** Start a session in the environment `default`, which the charts create, instead of the quickstart's `compose-sandbox`. Have the agent run a command, then run `kubectl -n cma get pods`. The session's pod appears beside the dispatcher's and, by default, goes away about 5 minutes after the agent's turn ends.